`anthropic-version` is a request header accepted by Create Workspace Member, the Claude API's beta endpoint for adding a user to a Workspace (`POST /v1/organizations/workspaces/{workspace_id}/members`). Its value is a string, and the header is optional for this endpoint. The example curl request for the endpoint includes it with the value `2026-10-21`:

```bash
-H 'anthropic-version: 2026-10-21'
```